**Security posture in the Compliance API is throttling me well under 600 requests a minute. Are those refused calls at least not counted?**

They are counted if the endpoint's own limit refused them. Security posture has a separate, lower rate limit in addition to the Compliance API's shared limit of 600 requests per minute. Both are keyed to your parent organization.

Each Security posture request that the shared limit lets through also counts against the endpoint's limit. When the endpoint's limit then returns a 429, that call has already used one request of the shared budget. Retrying in a tight loop therefore drains budget that your other `/v1/compliance/*` calls need. Wait the number of seconds in the `retry-after` header before trying again.